**Q: I've worked with the Anthropic TypeScript SDK for a while but haven't touched tunnels. Which methods create, fetch, list and archive them, and what types come back?**

Tunnels is a beta resource at `client.beta.tunnels`. Three of those methods return a single `BetaTunnel`:

- `client.beta.tunnels.create({ ...params })` sends POST /v1/tunnels.
- `client.beta.tunnels.retrieve(tunnelID, { ...params })` sends GET /v1/tunnels/{tunnel_id}.
- `client.beta.tunnels.archive(tunnelID, { ...params })` sends POST /v1/tunnels/{tunnel_id}/archive.

Listing is the exception on return type. `client.beta.tunnels.list({ ...params })` sends GET /v1/tunnels and returns a `BetaTunnelsPageCursor`. Archiving is a POST to the `/archive` path of the tunnel, and like `retrieve` it takes the tunnel's ID as its first argument.